`aggregator.Message()` returns the final message that the Claude API C# SDK built from a stream's events. It is called on the `MessageContentAggregator` that was passed to `CollectAsync`, once the `await foreach` loop has ended:

```csharp
var aggregator = new MessageContentAggregator();
await foreach (RawMessageStreamEvent streamEvent in client.Messages.CreateStreaming(parameters).CollectAsync(aggregator))
{
    // handle events
}
Message message = aggregator.Message();
```

The returned `Message` carries the content, tool inputs, stop reason and usage, so none of these has to be pieced together from the stream's deltas.